Chapter 4 of Anthropic's financial services guide to building autonomous AI agents is titled "Agentic use cases for financial services." It says that, with the right agentic foundations in place, financial services organizations can apply autonomous AI agents across a variety of high-impact use cases. The chapter names four of them: fraud detection and prevention, customer service automation, portfolio optimization and advisory, and code modernization.